`eager_input_streaming`, the Claude API tool field that streams tool-input fragments as they are generated, may be rejected by a proxy or gateway that sits in front of the API. For that reason, code that points its client at a custom `base_url` should leave the field off its tool definitions. The exception is when the upstream behind that URL has been confirmed to be the real API.